**A conversation about two charts and two Anthropic APIs**

Priya, who had just joined the developer tools team at a company that uses the Claude Platform, was asked for two weekly charts. The first would show how much code engineers changed with Claude Code and how they used its tools. The second would show the company's token consumption and spend.

"Can one API feed both?" she asked Tomás, an organization admin.

"Treat them as separate jobs," he said. "The first chart belongs to the Claude Code Analytics API. It covers three things about Claude Code: sessions, code changes and tool usage. You get daily figures for each user, including lines of code, commits, pull requests and tool acceptance."

"What do I authenticate with?"

"A Console Admin API key, the kind that begins `sk-ant-admin01-`. The Claude Code Analytics API is part of the Admin API, and an organization admin creates the key on the Admin keys page in the Claude Console. I can do that for you."

Priya had noticed that the daily metrics also list an estimated cost by model. "Couldn't I add those up for the spending chart?"

"Those are estimates, and they describe Claude Code activity. Your second chart asks how many tokens the organization used and what they cost. That is the purpose of the Usage and Cost Analytics API, which tracks both for the organization."

She wrote the split at the top of her plan: code changes and tool usage from the Claude Code Analytics API with a Console Admin API key, token usage and costs from the Usage and Cost Analytics API.